# Postmortem: A Summarization Job That Wrote the Claude Prompt Cache and Never Read It

**What happened.** A job on the Claude API asked ten questions about one long report. All ten requests carried an identical prefix with a `cache_control` breakpoint at its end, and all were launched at once. Every request paid full price.

**Cause.** A prompt cache entry becomes readable only once the first response begins streaming. The ten requests were writing at the same time, so none could read what the others were producing.

**Fix.** The job now sends one request and waits for its first streamed token, not for the whole response. It then fires the remaining nine, which read the freshly written entry.

**Second finding.** A later stage used ten parallel agent workers, each assembling a slightly different prompt over the same report. That produced ten separate entries with no reads between workers. Because input cost dominates this job, two layouts were suitable: fewer lanes over a byte-identical shared prefix, or one worker making ten sequential passes. The team chose the single worker, which turned those writes into reads.

**Rejected proposal.** An engineer suggested pre-warming each worker's prompt with a `max_tokens: 0` request, which writes the cache before real traffic. Warming many distinct prefixes speculatively costs a ~1.25× write apiece, and that can exceed the value of the latency saved. Pre-warming is also the wrong tool when a prefix varies per request or per user, since nothing is shared, and when a prefix is small or under the cacheable minimum, since the cold-write penalty is negligible.